**One Console page, two access paths (Claude Platform on AWS)**

A single Claude Console page on Claude Platform on AWS can mix elements that IAM actions govern with elements that they do not, depending on whether each goes through the AWS gateway. Two pages mostly use the gateway: **Workspaces** leaves out spend limits, and **Agents** leaves out its **Observability** tab. Three pages mostly avoid it. The gateway carries just the **Compliance API** toggle on **Compliance**, the agent list on **Agents overview**, and the **Request higher limits** button on **Rate limits**.